Late on a Friday, Rashid tried a new combination of models for his support-ticket agent: one to do the work, another to give second opinions. The Python call that creates the agent came back with a 400 error, and no session had even started.

That is how Claude Managed Agents (beta header `managed-agents-2026-04-01`) reports an ineligible advisor. The advisor is the more capable model named in the roster entry `{"type": "advisor", "model": ...}` within `multiagent.agents`. Two conditions apply when the agent is saved. The named model must be permitted as an advisor, and its pairing with the agent's own model must be one the platform allows. An ineligible pairing returns a 400 on `agents.create` rather than failing at runtime, so Rashid learns of it before any ticket is handled. He should review both model IDs in `client.beta.agents.create`. One example pairing is `claude-sonnet-5-5` as the working model with `claude-opus-5-5` as the advisor.